**I hate coming back after lunch to find zero progress and one question from the agent. Can Claude Fable 5.1 be told to work around the question?**

Yes, through Anthropic's "Delivering work" system prompt block. When a question comes up partway, Claude Fable 5.1 is told first to do everything that doesn't depend on the answer. Then it states the assumption it made. If proceeding on a wrong guess would be unsafe or would make the work useless, it instead puts the question at the end of a turn that also delivers that progress.

Blockers follow the same pattern. If one part can't be done, the model completes every other part in full and says exactly what it left out and why. Scaling the task down remains your call.